Testing a Claude Code slash command can begin with the file's syntax and structure, move on to its frontmatter fields (the YAML settings between the `---` markers), continue by invoking the command by hand, and then exercise its arguments. Those four steps are Levels 1, 2, 3 and 4, in that order, of the leveled testing scheme laid out in testing-strategies.md. That file is a reference of the command-development skill, which Anthropic publishes in the plugin-dev plugin of its claude-plugins-official repository.